**Reply to a forum question: "My refund tool never shows up in search"**

*Asked: our Claude API agent on `claude-sonnet-5-5` uses `tool_search_tool_regex_20251119`. A deferred tool called `reverse_charge` handles refunds, but searches come back with `tool_references` empty. Is the API failing?*

An empty `tool_references` array in a `tool_search_tool_search_result` is the ordinary answer for a search that ran and matched nothing.

Regex search looks at a tool's name, its description, its argument names and its argument descriptions. On this model and the others that support tool search, Claude uses broad patterns, something like `".*weather.*"` for a weather tool. A pattern built around "refund" misses your tool if none of those four fields contains the word. A quick Python check on the name shows it:

```python
import re
print(re.search(r".*refund.*", "reverse_charge", re.IGNORECASE))  # None
```

Repeat that for the other three fields. Upper versus lower case can be ruled out, since matching is case-insensitive. The simple remedy is to put common keywords such as "refund" into the description.

If you want matching by meaning, through embeddings or semantic search, the built-in variants don't provide it, but a custom search tool can. When Claude calls that tool, your code responds with a standard tool result naming what it found:

```json
{
  "type": "tool_result",
  "tool_use_id": "toolu_your_tool_id",
  "content": [{ "type": "tool_reference", "tool_name": "reverse_charge" }]
}
```

The API expands that `tool_reference` as it would a built-in result, and `reverse_charge` must still be defined in the top-level `tools` parameter.